**`vaults/team.yaml`**

`vaults/team.yaml` is an example vault file for `ant apply`, the command in Anthropic's `ant` CLI (2.18.0 or later) that syncs Managed Agents resources from a repo. It holds `display_name` and, optionally, metadata, and nothing else:

```yaml
display_name: Team
```

The file defines the vault as a container and never contains a credential. A filename alone does not make a vault, so a vault file kept outside the `vaults/` directory needs `type: vault`.